**`strictKnownMarketplaces`**

`strictKnownMarketplaces` is a Claude Code managed setting that limits which marketplaces people can add and install plugins from. Its value is a list of marketplace entries, each with a `source`. This example lists a GitHub repository and a URL:

```json
"strictKnownMarketplaces": [
  {
    "source": "github",
    "repo": "acme-corp/approved-plugins"
  },
  {
    "source": "url",
    "url": "https://plugins.example.com/marketplace.json"
  }
]
```

An `npm` entry matches nothing, so the example has a `url` entry in its place.